**Q: Hi! I'm a grad student and my PI just invited me to our workspace on the Claude Team plan for scientists. I was excited to try Claude Science, but I can't seem to use it. Do we have to buy it separately?**

No separate purchase is needed, because Claude Science is included with every seat on the Claude Team plan for scientists. It does have to be switched on for your organization first. An Owner or Primary Owner needs to turn it on in Organization settings > Claude Science (claude.ai/admin-settings/claude-science). Ask whoever holds one of those roles in your workspace to check whether that setting has been enabled.